**What's the exact command to add Playwright to Claude Code, and can you explain the `-y` I see in examples?**

Run this in your terminal, outside a `claude` session:

```bash
claude mcp add playwright -- npx -y @playwright/mcp@latest
```

It registers the Playwright MCP (Model Context Protocol) server, which gives Claude a browser to control, under the name `playwright`. The part after `--` is what Claude Code runs to start the server. The `-y` belongs to `npx` and tells it to install the package without prompting.

Because the server runs through `npx`, Node.js 18 or later is required. Claude Code confirms with a message like `Added stdio MCP server playwright with command: npx -y @playwright/mcp@latest to local config`, followed by a `File modified:` line.